Six evaluation criteria are suggested for judging how well Claude summarizes legal documents: factual correctness, legal precision, conciseness, consistency, readability, and bias and fairness. Settling on criteria like these ahead of time is worthwhile because the quality of a summary is notoriously hard to evaluate. Clear-cut, objective metrics are often missing, and the judgment can be highly subjective, since different readers value different aspects of a summary.